**Posting the Friday status note**

Each Friday, Ravi, a program manager at a logistics firm, writes a short note on how his project is going and flags whether it is on course. He wants to post it to Linear from a script and read back earlier notes.

Linear calls these notes project updates, which are status-update posts. The linear-api skill reference in Anthropic's claude-tag-plugins repository lists their fields in the Linear GraphQL API as `body`, `health`, `user`, `project` and `createdAt`. A new one is posted with:

```graphql
projectUpdateCreate(input: {projectId, body, health})
```

The `body` is Markdown. Past posts are read with `projectUpdates(filter)` or individually with `projectUpdate(id)`. Ravi should keep that read apart from the mutation of the same name: `projectUpdate(id, input)` changes the project itself, while `projectUpdate(id)` as a query returns one status post.